Every message to a board-game rules bot includes the same long rulebook, and the developer is paying the full input rate for it each time on Claude Haiku 4.5. He wants to know what it would cost to store that text and reuse it.

Prompt caching fits: content is written to a cache and later read back. On Claude Haiku 4.5, the rates per million tokens (MTok) are:

| Operation | Price |
| :-- | :-- |
| 5-minute cache write | $1.25 / MTok |
| 1-hour cache write | $2 / MTok |
| Cache read | $0.10 / MTok |

Regular input on this model is $1 / MTok, so a write costs more than plain input and a read costs a tenth of it. These figures are for Claude Haiku 4.5; cache read pricing differs by model.